Comparing the API lists of two paired Zoom Events scopes turns up no difference in what they cover: `zoom_events_sessions:read` names the same seven APIs as `zoom_events_sessions:read:admin`. That pattern holds across the classic OAuth scopes for Zoom Events files, hubs, registrants, reports, sessions and speakers, each of which has a plain version and an `:admin` version. This pairing is recorded in `classic-scopes.md`, the classic scopes reference bundled with the Zoom plugin in the anthropics/knowledge-work-plugins repository.